**Slightly panicking here: I stopped my self-hosted worker and the folders under `/mnt/memory` vanished. Did I just wipe the agent's memories?**

No, the memories remain in the memory store. The directories under `/mnt/memory/` in a self-hosted Claude Managed Agents (beta) sandbox are local copies of the stores attached to a session, and removing them doesn't delete what the stores hold.

Their lifetime follows the worker, which is the process that claims sessions and runs their tools. It creates the directories at the moment it claims a session. It removes them once it finishes with that session, or when you stop the worker gracefully. Seeing them disappear after a graceful stop is therefore expected cleanup.